The word "latest" following the version number in About Claude means that this copy of the app is on the faster update track. A user gets there by opening Settings > Desktop app and picking "Latest"; the same place offers "Stable," the default. Choosing Latest covers only the machine being used and applies at its next update check. Closing Settings and using Claude > Check for Updates (Mac) or Help > Check for Updates (Windows) triggers that check. The control is Release channel in Claude Desktop for Mac and Windows.